**Per-turn nudges with no beta header**

Repeating a short instruction on each step of a tool loop can be done on the Claude API without losing the prompt cache, provided that history only grows. Each new user message lists its `tool_result` blocks first and ends with the reminder; the reminders from past turns are neither edited nor deleted. That pattern, a text block after the `tool_result` blocks with earlier copies kept, is the cache-preserving choice for applications that don't send the `mid-conversation-system-clear-at-2026-08-21` beta header and so can't use a `clear_at: "next_user_message"` system message.